Bundle targets are the attachments of a Claude Tag Bundle (a named set of access such as connectors and repositories) to Slack channels and workspaces, and to nothing else. This Python SDK call lists them:

```python
client = anthropic.Anthropic()

targets = client.beta.organization.claude_tag.bundles.targets.list(
    "capp_011CZkZjLP1cWxj5EtMmdgbq"
)

for target in targets:
    print(f"{target.id}: {target.type}")
```

An attachment to the Slack defaults, the organization-wide values set in claude.ai, never appears in this output. Check claude.ai for it. The Claude Tag API is in beta, for Claude Enterprise organizations only.